**Decision guide: three forks in a Zoom integration**

The Zoom plugin for Claude, a partner-built plugin in Anthropic's knowledge-work-plugins repository, uses its `general` skill as the routing hub when a request has to be matched to one or more Zoom products. That skill's preflight runbook includes a "Fast Decision Tree" with three branches.

**Is it unclear whether to use the Meeting SDK or the Video SDK?**
Route by UX model, meaning the experience the user will see. The runbook frames the choice between the two SDKs as Zoom meeting UI versus a fully custom session.

**How quickly must events arrive?**
The runbook names two event models, `webhooks` and `websockets`, and separates them by latency. An integration that needs the lowest-latency events should use websockets. In any other case, webhooks are acceptable.

**Did a scope or auth failure occur during execution?**
Scopes are the permissions granted to an app when it is authorized. When such a failure appears, the runbook's instruction is to pause and re-authorize with the correct app type and scopes.

| Situation | Runbook's direction |
|---|---|
| Unsure between Meeting SDK and Video SDK | Decide by UX model (Zoom meeting UI vs fully custom session) |
| Lowest-latency events needed | Websockets |
| Lowest latency not needed | Webhooks are acceptable |
| Scope/auth failure in execution | Pause, then re-authorize with correct app type and scopes |

Because `general` hands work on to product skills, the runbook also calls for confirming that every use-case links to the correct product skill chain.